**Spotting Agent Platform calls to Claude**

Check three parts of a Claude request URL. Is the host `aiplatform.googleapis.com`, `aiplatform.us.rep.googleapis.com`, `aiplatform.eu.rep.googleapis.com` or `{region}-aiplatform.googleapis.com`? Does the path contain `.../publishers/anthropic/models/{model}`? Is the ending `:rawPredict` or `:streamRawPredict`? A URL like that belongs to Claude Models on Google Cloud (Google managed), the offering that Google operates as part of Google Cloud's Agent Platform.